The Zoom plugin's `ui-toolkit/web` skill covers two TypeScript problems with the Zoom Video SDK UI Toolkit. A CSS import error is fixed by configuring TS/CSS handling, preferably with a global `*.css` module declaration; `@ts-ignore` should be avoided except in throwaway demos. A config type error is fixed by typing the config as `any`, as the skill's Next.js / React example does.

```typescript
const config: any = {
  videoSDKJWT: jwt,
  sessionName: sessionName,
  userName: userName,
  sessionPasscode: '',
  features: ['video', 'audio', 'share', 'chat', 'users', 'settings'],
};
```